A university's research computing lead, Tomás, is registering a place to send traces from the Claude API. He needs to know how to say whose activity it should capture: everyone's, a chosen few teams', or everyone's except some.

The answer is the `TelemetryDestinationWorkspaces` type. A telemetry destination is an OpenTelemetry destination registered for an organization, and this type states which of the organization's workspaces it covers. It takes one of three forms:

- `TelemetryDestinationWorkspacesAll`
- `TelemetryDestinationWorkspacesInclude`
- `TelemetryDestinationWorkspacesExclude`

The `include` and `exclude` forms each come with a workspace list, which is stored apart from the destination object and holds at most 1,000 workspaces. Tomás picks the form that matches the coverage he has in mind.